System card is the name Anthropic gives to the document that accompanies Claude Fable 5 and Claude Mythos 5, and its content falls under two subjects. The first is the safety evaluations of the models. The second is the decisions about their deployment. For other questions about these models, Claude Platform has dedicated pages: Pricing holds the full price list, and "Model deprecations" holds lifecycle status and retirement commitments.